Markdown files kept in the `seps/` directory, numbering taken from the pull request, responsibilities for sponsors, and status tracked with PR labels: these four elements made up the SEP process that the Model Context Protocol formalized in specification revision 2026-07-28. The arrangement was known as the PR-based SEP workflow, and MCP introduced it formally through SEP-1850.